A Claude Sheet is an Artifact whose `artifact_type` is `claude_sheets`, and the Compliance API's Download Code Artifact Content endpoint delivers it only when the request sets `multi_file_format=zip`. The ZIP archive that comes back holds exactly one .xlsx file, named `01-<id>.xlsx`, where `<id>` is an opaque identifier. That workbook has all of the Sheet's tabs but leaves out charts, conditional formatting and comments, among other things.

```
GET /v1/compliance/apps/code/artifacts/{artifact_id}/content?multi_file_format=zip
```